Every cover letter generated by a job-application assistant is a Claude request that the developer pays for. Now that applicants log in with their Claude accounts, she assumes the approval they click also lets her run those requests as them and charge them.

It does not. With Sign in with Claude, a beta feature, approving the sign-in tells the app who the person is. That approval gives the app no permission to use Claude on the user's behalf, and no permission to bill the user.

Claude Platform handles her actual goal with Linked billing, a separate feature that lets customers pay for the Claude usage in a product. If applicants are to cover the cost of their cover letters, she uses Linked billing for that and keeps Sign in with Claude for login.